`Esc` in Claude Code agent view (research preview) closes the peek panel, clears the input, or exits. On v2.1.323 or later, clearing a prompt takes two presses. If you opened agent view by backgrounding your session with `←`, the final `Esc` returns to that conversation. With vim editor mode on, `Esc` in the input switches from INSERT to NORMAL mode and keeps your text. `Ctrl+C` clears the input and exits when pressed twice; while on-screen text is selected, the press clears the selection instead. `Ctrl+D` deletes the character after the cursor, and on v2.1.311 or later two presses on an empty input exit.